To keep rollout simple, Lena planned to generate one long-lasting cloud key and have the whole security team use it when they move from Claude Enterprise to Claude Desktop on a cloud provider. The team does its work under Anthropic's verified cyber access.

That design conflicts with the Cyber Verification Program (CVP). Its security requirements don't permit long-lived cloud credentials, and each approved user must sign in as themselves, which rules out a shared identity. For Defense Access, the Cyber Verification Program article in the Claude Help Center explains when the credential rule applies, so an organization with Defense Access should look there. Lena should check the program's security requirements before she decides how users authenticate to the cloud provider, then choose a method in which every approved person signs in under their own identity.